**Briefing: the HyperFrames plugin from HeyGen**

HyperFrames is a plugin listed in the Claude plugin marketplace on claude.com, at claude.com/marketplace/plugins/hyperframes. The listing names HeyGen as the maker, and the description of what the plugin does is HeyGen's own.

HeyGen sums the plugin up in four words: "Write HTML, render video." That line names both ends of the work. HTML is the thing written, and video is the thing rendered.

After the summary line, HeyGen lists six areas that the plugin covers for HyperFrames. They can be sorted by the part of a video that each one concerns, although the grouping below is a study aid and not HeyGen's own arrangement.

- **Structure:** compositions.
- **Motion:** GSAP and runtime adapter animations.
- **Text and speech:** captions and voiceovers.
- **Sound and picture together:** audio-reactive visuals.
- **Capture:** website-to-video capture.

The marketplace entry also carries a few details about the plugin itself. It credits HeyGen under "Made by", offers a link for viewing the plugin's code, and showed an install count of 2,119 when the listing was recorded. The capabilities above are HeyGen's claims as they appear on the listing, which names each area without describing how it works.